An admin's update to an RBAC (role-based access control) custom role shows up in the Claude Compliance API feed at `GET /v1/compliance/activities`. To tell which role changed, read the tagged ID in the entry's `role_id` field. The entry that reports this kind of change has the type `rbac_role_updated`, a value that can also be passed to the `activity_types[]` query parameter to narrow the list.